**The 300-second limit on pauses and held keys**

Three hundred seconds is the longest `duration` for two of Claude's desktop actions. One pauses before the next step, which is useful when an application is still loading; a five-second pause has this input:

```json
{ "duration": 5 }
```

That action is `wait`. The other keeps a key or key combination, given in `text`, held down for the stated number of seconds, and is named `hold_key`. Both are member tools of `computer_toolset_20260801`, the computer use toolset on the Claude API.